For a board update, a finance lead at a publishing company wants a slide saying Claude Enterprise has paid off, and he plans to prove it with a chart of rising usage. That chart can't carry the claim. The adoption signals in Claude Enterprise analytics measure breadth (how many members use Claude) and depth (how much they rely on it). Both are leading indicators: they tell an admin that Claude is being used and give something to act on, but they don't show what the use produced. To see what usage is delivering, he pairs the signals with the outcomes of the work itself. His slide therefore puts the editorial team's active members and chats per active member beside that team's own results, such as how its manuscripts are moving through review.